**Recipe: three Python calls from rubric text to a working agent**

*You need:* the Anthropic Python SDK, an existing Claude Managed Agents agent in `agent`, and an existing environment in `environment`. Both are created separately, before this script runs. Defining outcomes is in beta under the header `managed-agents-2026-04-01`. The beta covers the Claude API, Claude Platform on AWS, and Claude Models on Google Cloud (Anthropic managed).

*You get:* a session working toward an outcome, meaning a described result that a grader scores against a markdown rubric.

```python
from pathlib import Path

from anthropic import Anthropic

client = Anthropic()

RUBRIC = """# DCF Model Rubric

## Output Quality
- All figures are in a single .xlsx file with clearly labeled sheets
"""
Path("/tmp/rubric.md").write_text(RUBRIC)
rubric = client.files.upload(file=Path("/tmp/rubric.md"))

session = client.beta.sessions.create(
    agent=agent.id,
    environment_id=environment.id,
    title="Financial analysis on Costco",
)

client.beta.sessions.events.send(
    session_id=session.id,
    events=[
        {
            "type": "user.define_outcome",
            "description": "Build a DCF model for Costco in .xlsx",
            "rubric": {"type": "file", "file_id": rubric.id},
            "max_iterations": 5,
        }
    ],
)
```

**First call.** The markdown is written to disk and sent to the Files API with `client.files.upload`. The returned object's `id` attribute, `rubric.id`, identifies the uploaded file.

**Second call.** `client.beta.sessions.create` refers to the agent through `agent` and to the environment through `environment_id`. It builds neither of them.

**Third call.** The outcome event points at the upload with `"type": "file"` and `file_id`. Work begins when the event is received.

*Variation.* The `rubric` object has a second form. Replace it with `{"type": "text", "content": RUBRIC}` to send the markdown inline, and the upload step drops out. Keep the upload when several sessions will share the same rubric, since reuse across sessions is what the Files API route is for.